**Q: We have no evals for our agent whatsoever. I assume that means the single-agent-loop-kit can't do anything for us yet?**

That assumption is mistaken. The Baseline step of the skill in Anthropic's single-agent-loop-kit treats finding nothing as a normal place to start. Claude first searches eval directories, test suites that call the agent, CI jobs, golden sets, labelled transcripts and dashboards. For each one it finds, it notes what is measured and whether the whole system is tested end to end or only one subagent. That list goes into `single-loop/PLAN.md` under "Evals", together with any gaps, such as a rule nothing checks or a common path with no task. When the search turns up nothing, Claude writes "none found, built in this step" there and moves on to building the set with you.